**Q: On Linux, I keep choosing "Yes, and don't ask again" in Claude Code and it never sticks. Restarting doesn't help. I use the sandbox. Ideas?**

Run `claude doctor` or `/status` and look for `Sandbox mask files left behind at write-deny paths`. A mask file is a 0-byte read-only placeholder, and if one is left where a settings file belongs, such as `.claude/settings.local.json`, your "Yes, and don't ask again" choice fails to save. Restarting changes nothing because the sandbox binds that file read-only again at every start.

This warning shows on Linux and WSL2 with sandboxing enabled and filesystem isolation on. The cure is to delete the file with `rm <path>`, but only after quitting all sessions that can write there and letting their leftover commands finish.